**Why a fast reply should not claim prior knowledge**

"I've been following Ridgeline for a while and love what you're building" is a poor line in an instant response to an inquiry. The reply arrives so quickly that the prospect can tell no one had time to research them, which makes the remark even more transparent than ordinary template language. The speed is the impressive part and needs no decoration, so a draft should draw only on the prospect's own message. That instruction to Claude, and the Ridgeline example, come from the gotchas file of speed-to-lead, a skill in Anthropic's Small Business plugin.